Keep one stable profile ID per customer: that is the expectation for companies that serve their own customers with zero data retention (ZDR) through Claude. If the ID has to change, a second change shouldn't follow within any 30-day period. Order matters too, because the new ID shouldn't appear on a request until the profile behind it has been marked as ZDR-eligible. These rules apply whenever you replace an end customer's user profile on Claude Platform.